**The `path` field of a `plugin_errors` entry**

`path` appears on an entry of `plugin_errors`, the array of plugin load-time errors in Claude Code's `system/init` event, when a directory or archive passed with `--plugin-dir` itself fails to load. Its value is the resolved absolute path of that directory or archive. In a `claude -p` run that has several `--plugin-dir` values, `path` tells which one failed. The field requires Claude Code v2.1.283 or later.